A team that depends on several Claude models may want to check where each one stands in its lifecycle and what has been committed about its retirement. One example of such a commitment is that Claude Opus 5, a legacy model that is still available, retires no sooner than July 24, 2027. Status and retirement commitments for all Claude models are gathered on a single Claude Platform page, "Model deprecations", at https://platform.claude.com/docs/en/about-claude/model-deprecations.